**Q:** Our batch workload on `claude-opus-5-6` looked odd on January 15. What are the exact parameter names for narrowing the Claude usage report down to it? I keep guessing singular versus plural.

**A:** Two are plural and one is singular: `models[]`, `service_tiers[]` and `context_window[]`. Used together on the usage endpoint of the legacy Usage and Cost API, they return only usage that matches all three. This request gives hourly buckets for that model, the `batch` service tier and the `0-200k` context window:

```bash
curl "https://api.anthropic.com/v1/organizations/usage_report/messages?\
starting_at=2025-01-15T00:00:00Z&\
ending_at=2025-01-15T23:59:59Z&\
models[]=claude-opus-5-6&\
service_tiers[]=batch&\
context_window[]=0-200k&\
bucket_width=1h" \
  -H "anthropic-version: 2026-10-21" \
  -H "x-api-key: $ANTHROPIC_ADMIN_KEY"
```

It works for Claude Console organizations with an Admin API credential. New integrations belong on the beta Usage and Cost Analytics API.